`SKILL.md` inside a directory is what makes a custom Agent Skill in Claude Code. After you create that directory, Claude Code discovers the Skill and Claude uses it automatically when relevant. The file opens with YAML frontmatter holding the required `name` and `description` fields, followed by the guidance:

```markdown
---
name: your-skill-name
description: Brief description of what this Skill does and when to use it
---

# Your Skill Name

## Instructions
[Clear, step-by-step guidance for Claude to follow]
```